**The three-prompt limit on critical-path countdowns in Claude Code**

Critical-path removal prompts, which ask about dangerous deletes such as `rm -rf ~`, can carry a two-minute countdown in the terminal in `auto` and `bypassPermissions` modes on Claude Code v2.1.281 and later. Claude Code counts the ones that expire. Once three have run out unanswered in a session, it stops displaying them and denies right away any removal it would have prompted for. The count starts over when you send a new message.